# MCP helpers and the Messages tool runner

The Model Context Protocol (MCP) lets a server expose tools, prompts and resources. The Anthropic Python SDK includes helpers in `anthropic.lib.tools.mcp` that convert these MCP types into Anthropic API types. They are installed with `pip install anthropic[mcp]` and require Python 3.10+.

A resource is read from the server by URI. When the data should become an uploaded file, `mcp_resource_to_file` converts the result into the value that `client.files.upload` takes. In the code below, `mcp_client` is an initialized MCP `ClientSession` and `client` is an `AsyncAnthropic` instance.

```python
from anthropic.lib.tools.mcp import mcp_resource_to_file

resource = await mcp_client.read_resource(uri="file:///path/to/data.json")
uploaded = await client.files.upload(file=mcp_resource_to_file(resource))
```

Conversion can fail, because MCP carries values that the Claude API does not accept. A conversion function that meets such a value, for instance audio content or an unsupported MIME type, raises `UnsupportedMCPValueError`.

MCP tools reach the model through the beta Messages tool runner, wrapped with `async_mcp_tool` (or `mcp_tool` for the sync client):

```python
from anthropic.lib.tools.mcp import async_mcp_tool

tools_result = await mcp_client.list_tools()
runner = client.beta.messages.tool_runner(
    model="claude-sonnet-5-6",
    max_tokens=1024,
    messages=[{"role": "user", "content": "Use the available tools"}],
    tools=[async_mcp_tool(t, mcp_client) for t in tools_result.tools],
)
```

One tool from elsewhere in the SDK does not belong in this list: `bash` from the agent toolset in `anthropic.lib.tools.agent_toolset`. The Messages tool runner does not call `close` on its tools, and the result is one leaked shell per run. `bash` should be filtered out, or run under the session tool runner or the environment worker, which execute a managed agent's tools in a self-hosted environment.